**Q: I'm fairly new to git, and a command that deletes branches makes me nervous. When is `/clean_gone` supposed to be used, and is it risky?**

The README for Anthropic's Commit Commands Plugin for Claude Code calls `/clean_gone` safe to run, and its reason is that the command only removes branches that have already been deleted remotely. Those are the local branches marked [gone]. As for timing, the README recommends running it periodically to keep the branch list clean. It names a few good moments: after merging multiple pull requests, after merged branches have been deleted from the remote, when the local branch list is cluttered with stale branches, and during regular repository maintenance. Its tips suggest a weekly run.